"No such file" is the error that keeps appearing in a marathon organizer's results assistant. One step unpacks the timing data with a shell command on the organizer's server, and the next step runs analysis code that can't find it.

The assistant offers both the Claude bash tool and the code execution tool, which gives Claude two separate execution environments. Bash tool commands run in the local session that the application owns. The code execution tool runs in Anthropic's sandboxed container. State is not shared between them, so files unpacked on the server are absent from the container.

The application should prompt Claude to distinguish the two environments. A prompt for this assistant might read: "The timing files are in the local bash session. The code execution container is separate and does not have them." Analysis that needs those files can then be requested as a bash command.